**Do I need to paste our RCM columns into the Claude Cowork prompt?**

*If I write "our standard format," Claude can't possibly know what that means, right? I was about to paste in every column header.*

You can skip the pasting. In Claude Cowork, the working folder, which is the folder on your machine that you give Claude access to, can supply the format. With your risk and control matrix (RCM) template and prior-year narrative sitting in it, "our standard format" resolves to your actual columns and headings. For a closer match on style, drop an example you like into the same folder, and Claude matches its structure and voice.